**Timeline: What the Remember Plugin Does With a Claude Code Session**

Remember is a memory plugin for Claude Code. This timeline follows one session through its pipeline, from capture to the moment the memory returns to Claude.

**Step 1: extraction and filtering.** The session's conversation is extracted and filtered before any summary is written.

**Step 2: summarization.** Claude Haiku summarizes the filtered session, and the summary goes into a daily buffer, the place where a day's entries collect.

**Step 3: every hour.** Hourly compression consolidates the entries that belong to the same day.

**Step 4: every day.** Daily consolidation sorts everything into files by age. The "recent" files span 7 days, and anything older belongs in the "archive" files.

**Step 5: the next session start.** When the user opens a new Claude Code session, Remember injects relevant memory into Claude's context automatically. Context here means the material Claude has available during the session.

Two kinds of code that ship with the plugin carry out this sequence. A Python-based processing pipeline handles the extraction, summarization and consolidation. Shell scripts handle orchestration, which is the coordination of those processing steps, and the scripts have locking and cooldowns built in.